**Q: Surely Claude Code users push back on permission prompts about as often as they push back on Claude's plans?**

The numbers are far apart. Anthropic reported in August 2026 that users approved 97% of permission prompts in Claude Code, a rejection rate of only 3%. When Claude presented a plan for approval, users rejected 39% of them. Anthropic acknowledged that most permission prompts are likely for safe, routine commands, which accounts for some of the approvals. It still argued that an approval rate that high suggests many users are clicking through reflexively and not reviewing each command. The comparison was part of its case for making auto mode, where a classifier checks each tool call, the default.